Only runs on a protected branch should match a GitHub Actions federation rule when pull-request runs and feature branches have no business calling the Claude API. GitHub's identity token reports the branch as a full ref, such as `refs/heads/main`, and a Workload Identity Federation (WIF) rule can demand that value. Use your release branch instead if that is the one you trust. The condition goes in the `match` block, under `claims`, as the `ref` entry:

```json
"claims": { "ref": "refs/heads/main" }
```